An application that needs Claude to read images can pick from twenty models. Among Haiku models, `claude-haiku-5-5` and `claude-haiku-4-5-20251001` qualify. The Sonnet choices are `claude-sonnet-4-6`, `claude-sonnet-5`, `claude-sonnet-5-5` and `claude-sonnet-5-6`. Opus has the most entries: `claude-opus-4-5-20251101`, `claude-opus-4-6`, `claude-opus-4-7`, `claude-opus-4-8`, `claude-opus-5`, `claude-opus-5-5` and `claude-opus-5-6`. Fable contributes `claude-fable-5`, `claude-fable-5-1` and `claude-fable-5-2`, while Mythos adds `claude-mythos-preview`, `claude-mythos-5`, `claude-mythos-5-1` and `claude-mythos-5-2`. Each of these is a supported model for the stable feature named vision.